**`sample_triples.json` and `alias_map.json`**

`data/sample_triples.json` is the gold set shipped with the Claude Cookbook's knowledge graph guide: a small, hand-labeled reference covering two of the corpus articles. Graph quality is measured as precision and recall against it. Its companion, `data/alias_map.json`, normalizes surface-form variants, the different ways a text writes one name, to the gold names. With it, "the Moon" and "Moon" count as the same hit. The Python notebook loads both files before scoring.

```python
data_dir = Path("data")
if not data_dir.exists():
    data_dir = Path("capabilities/knowledge_graph/data")
with open(data_dir / "sample_triples.json", encoding="utf-8") as f:
    gold = json.load(f)
with open(data_dir / "alias_map.json", encoding="utf-8") as f:
    ALIASES = json.load(f)
```